`retry-after` is the header that tells you how long to wait when the Claude Admin API's IP allowlist endpoints (beta) answer with status 429. That status means the organization is over one of two rate limits: 300 read requests per minute or 60 write requests per minute. Both apply per organization and are separate from the rate limits of other Admin API endpoints. A write counts toward the 60 even when it leaves the list unchanged.